**Style guide for naming commands in our Claude Enterprise admin CLI**

Our internal command-line tool wraps the write side of the Admin API for a Claude Enterprise (claude.ai) organization. Command names should say what the underlying endpoint does, and the help text should state the scope that the Enterprise Admin API key must hold.

**Rule 1: "sign-out" and "remove" are separate verbs.** `member sign-out` maps to `POST /v1/organizations/users/{user_id}/sign_out`, which signs the person out everywhere and leaves their membership intact. That endpoint is in beta, and the help text must say so. `member remove` maps to `DELETE /v1/organizations/users/{user_id}`, after which the person is no longer a member.

**Rule 2: invites are "sent", "checked" and "withdrawn".** Sending is `POST /v1/organizations/invites`. Checking status is a `GET` on that collection or on `/v1/organizations/invites/{invite_id}`. Withdrawing is a `DELETE` on `/v1/organizations/invites/{invite_id}`, and it applies before the invitation has been accepted.

**Rule 3: users type "group", and the code sends `rbac_groups`.** `group create` posts to `/v1/organizations/rbac_groups`. `group rename` and `group delete` both target `/v1/organizations/rbac_groups/{rbac_group_id}`, using `POST` and `DELETE` respectively. Note in the help text that Claude Console (Claude Platform) organizations cannot reach group endpoints at all.

**Rule 4: print the scope beside every write command.**

| Commands | Scope |
| --- | --- |
| `POST` or `DELETE` on members and invites | `write:members` |
| `POST` or `DELETE` on groups | `write:rbac_groups` |

One case needs both scopes. Assigning the `managed` organization role, whose permissions come from the custom roles attached to the member's groups, requires `write:rbac_groups` on top of `write:members`.